**Q: Which Claude models did version 0.1.0 of the C# SDK add? And weren't Agent Skills a much later addition?**

Agent Skills support was already there in that release. Version 0.1.0 of the Anthropic C# SDK, released on 2025-10-27, added support for Agent Skills along with two models. One was listed by its ID, `claude-opus-4-1-20250805`. The other was Claude Sonnet 4.5, which came together with context management features. The release took something away as well: it removed older deprecated models. So a C# project on 0.1.0 had SDK support for Claude Opus 4.1 under that ID, for Claude Sonnet 4.5, and for Agent Skills.